**Group and sort icon (Claude Desktop, current layout)**

The **Group and sort** icon arranges the session list in the sidebar of Claude Desktop's Code tab. In the current layout it stays hidden until you hover over a heading in that list, and then you click it. Archived sessions are found by selecting **View all** and opening the **Archived** tab. If no such tab appears, open the **Active** menu and select **Archived** there.